# How much one Message Batch can hold

Each Message Batch sent to Claude Platform's Message Batches API has two ceilings: a count of 100,000 Message requests and a total size of 256 MB. A Message Batch is the set of Messages requests submitted together for asynchronous processing. Whichever ceiling is reached first is the one that limits the batch, so staying under only one of them is not enough.